Engineers at a concert-ticketing company agree that Claude should be reached through AWS, but two of them turn out to mean different products. Anthropic announced two routes in spring 2026.

**Claude in Amazon Bedrock** opened to all Amazon Bedrock customers on April 16, 2026. It offered Claude Opus 4.7 and Claude Haiku 4.5 self-serve from the Bedrock console, through the Messages API endpoint at `/anthropic/v1/messages`.

**Claude Platform on AWS** launched on May 11, 2026. It brought the Claude API to Anthropic-managed infrastructure accessible through AWS, with AWS billing and IAM authentication. At launch it included the full Messages API and also the Files API, Message Batches API, Claude Managed Agents, Agent Skills, code execution and tool use.

If the team wants to start from its Bedrock console, the first route matches. If it wants Claude Managed Agents on the AWS bill, the second listed that at launch.